Verifying the signature on a workload identity federation token requires the issuer's signing keys, and the Claude API offers three ways to get them. Anthropic can resolve them from the issuer's OIDC discovery document (`discovery`), download them from one fixed JSON Web Key Set URL (`explicit_url`), or use a static set that you hand over (`inline`). Discovery applies when you state no preference. The choice is the `type` value inside the optional `jwks` parameter of the beta Create Federation Issuer endpoint, `POST /v1/organizations/federation_issuers`.